**If a thinking block in my history came from an account that later got into trouble, will my Claude API request error out?**

No. When you send a conversation back to the Claude API, it can contain thinking blocks, the reasoning Claude produced on earlier turns. If another account produced one of those blocks and that account is no longer in good standing, the API can drop the block. The request still goes through, and the model writes its answer without that block's reasoning.

This behavior covers requests to Claude Fable and Claude Mythos models, Claude Opus 5.6, Claude Opus 5.5, Claude Opus 5, Claude Sonnet 5.6, Claude Sonnet 5.5, and Claude Haiku 5.5.